**Annotated comparison: two `config` values for a Claude Managed Agents environment**

The `config.type` field of a Managed Agents environment determines where an agent's tools execute. An environment is the reusable template that a session names in `environment_id`. Here is the cloud form in the TypeScript SDK:

```ts
const env = await client.beta.environments.create({
  name: "my_env",
  config: {
    type: "cloud",
    networking: { type: "limited", allow_package_managers: true, allow_mcp_servers: true },
  },
});
```

- `type: "cloud"` places the containers in Anthropic's infrastructure.
- `networking` lives inside `config`. The `limited` policy is deny-by-default.
- `allow_package_managers: true` permits registries such as PyPI and npm, and `allow_mcp_servers: true` permits the MCP server endpoints configured on the agent. Both flags default to `false`.

The self-hosted form replaces that `config` with a shorter one:

```ts
config: { type: "self_hosted" }
```

- `type: "self_hosted"` moves tool execution into your own infrastructure. A worker that polls outbound connects your container to the platform, and `bash`, file operations and code all run in that container.
- The agent loop is not part of the move and remains with Anthropic.
- `networking` is omitted because the block does not apply to this type. You control what your container can reach.

One difference is invisible in both snippets. Sessions can attach `file` and `github_repository` resources as well as memory stores, and in a self-hosted sandbox these behave differently than in a cloud environment. A session definition that works against the first environment needs its resource handling reviewed before it is pointed at the second.